**Q: I just became general counsel at a private company and I'm setting up Anthropic's Corporate Counsel Plugin. Which modules should I switch on, and how would that differ for other roles?**

For a GC (general counsel) at a private company, the README of the Corporate Counsel Plugin (`corporate-legal` in claude-for-legal) lists M&A, Board & Secretary and Entity Management. A GC at a public company gets a different trio: M&A, Public Company and Board & Secretary. Narrower roles use a single module. In-house M&A counsel activate M&A, and a corporate or assistant secretary activates Board & Secretary. Legal ops staff and solo GCs have no fixed set, and the README tells them to mix and match whichever modules apply.